**Three Misconceptions About Consistent Claude Output**

*"A careful description of the format works as well as a sample."* An example of the desired output constrains Claude's response more effectively than abstract instructions do. A developer who wants repeatable reports should put a sample report in the prompt.

*"A sample has to be a finished, realistic piece of writing."* A skeleton is enough. Anthropic's competitor-analysis template uses a made-up company and tells Claude what belongs in each field, including how long it should be:

```xml
<competitor>
  <name>Rival Inc</name>
  <overview>A 50-word summary.</overview>
  ...
  <strategy>A 30-word strategic response.</strategy>
</competitor>
```

The ellipsis stands for a nested analysis block omitted here. Nobody had to write an overview of Rival Inc, because the placeholder text states the content and the word target: 50 words for `<overview>` and 30 for `<strategy>`.

*"Once the format is fixed, the facts will be consistent too."* Shape and substance are separate problems with separate techniques. A sample shows Claude what the output should look like. Retrieval gives Claude a fixed body of information on which to base its answers. Consider a museum chatbot whose replies always arrive in tidy tags: the tags say nothing about which opening hours are correct. Applications that need the same context every time, such as chatbots and knowledge bases, call for retrieval, which grounds Claude's responses in a fixed information set. For the museum, that set would be its own visitor articles, supplied to Claude in the prompt.